**Where a credential value goes when the Agent Proxy runs on a VM**

You have a token, and you want it to live with Claude Code's self-hosted Agent Proxy on a VM instead of in claude.ai. One option is to write it to a file on the proxy's machine, from your own terminal, as a `file:` value. Another is to keep it in a cloud secret manager that the proxy reads. Either way, the proxy's secrets file needs an entry for the value, and on claude.ai you enter that entry's id where the value would otherwise go. The resulting credential is a secret reference.